**Can I work on a Lovable app from inside Claude Code, or do I have to keep switching over to Lovable?**

You can stay in Claude Code. The Lovable plugin, listed in the Claude plugin marketplace on claude.com, connects Claude Code to Lovable's AI-powered app builder. Through it you can build a full-stack Lovable app, iterate on it, deploy it and manage it without leaving Claude Code. Its listing names the workflows it targets most directly: creating new apps, sending change requests, managing Cloud Postgres databases and publishing to live URLs. So the whole cycle, from a first description through to a deployed app, can run from the Claude Code session.